At a game studio, engineers reach Claude through Amazon Bedrock, but their AWS SDK configuration redirects calls to an internal relay host. After the studio restricts machines to Bedrock, those sessions are refused, and Marco wonders whether the relay makes them custom endpoints.

It doesn't. Under Claude Code's managed `allowedProviders` setting (v2.1.285 or later), such a session stays under `"bedrock"` rather than `"customEndpoint"`, so this list is still the right one:

```json
{
  "allowedProviders": ["bedrock"]
}
```

What's missing is a pin, an endpoint variable's value set in a managed `env` block. The AWS SDK variables `AWS_ENDPOINT_URL`, `AWS_ENDPOINT_URL_BEDROCK`, and `AWS_ENDPOINT_URL_BEDROCK_RUNTIME` need one when they point outside Bedrock's own service. Marco sets the relay's address for the variable his engineers use in managed `env`, and Claude Code admits sessions whose value is the same.